**Budget (Claude Managed Agents session)**

A budget is a hard cap on what a Claude Managed Agents session spends, counted at list rates. Anthropic announced it on August 7, 2026. When a session reaches its budget, it starts no new model requests. It pauses, and its stop reason, the value that reports why a session stopped, is `budget_reached`. The budget's amount is expressed in cents, so "500" means $5.